**Cosine distance**

Cosine distance is a term that appears often in vector database documentation, which developers consult when building RAG (retrieval-augmented generation) pipelines with Claude. It is defined as:

```
1 - cosine similarity
```

Cosine similarity is the cosine of the angle between two embedding vectors. With cosine distance, values close to 0 mean high similarity and larger values mean less similarity. The direction is therefore the reverse of cosine similarity, where values near 1 mark the closest matches.